The `managed-agents-2026-04-01` beta header must stay off memory store calls in Claude Managed Agents. Memory stores, which hold text documents that persist across sessions, are in public beta under their own header, `agent-memory-2026-07-22`, and a memory store request that carries both headers returns a 400. The `managed-agents-2026-04-01` header still has a role nearby: attaching a store to a session counts as a session call, so that request uses it.